**Big tool outputs are bloating my context. Could I tag the `tool_result` message with `clear_at` so it expires, maybe after three turns?**

Neither part of that passes validation. In the Claude Messages API, `clear_at` (beta, header `mid-conversation-system-clear-at-2026-08-21`) is permitted only on messages with role `"system"`, and `tool_result` blocks travel in `user` messages. The field also takes just two values: `"never"`, the default, and `"next_user_message"`, which stops the message from rendering once a later user message exists. The matching errors look like this:

```text
messages.3.clear_at: clear_at is only permitted on role 'system' messages
messages.3.clear_at: Input should be 'next_user_message' or 'never'
```

Don't move raw tool output into a system message as a workaround, since that gives the text operator-level authority.